**When only Anthropic support can change an IP allowlist**

For some organizations, Anthropic sets the IP allowlist, and Anthropic support is then the only route to changing it. A call from such an organization to the Claude API's beta Replace IP Allowlist endpoint (`POST /v1/organizations/ip_allowlist`) fails with status 403. Besides the general HTTP errors common to all methods, this endpoint has its own codes, which are read from `error.details.error_code` in the response body. In this case the value is `ip_allowlist_changes_disabled`.